**Once I spot something shady using the Malwarebytes plugin in Claude, I can send it back to Malwarebytes too, can't I? It isn't lookup-only?**

Correct. Besides checking links, emails, phone numbers and domains against Malwarebytes threat intelligence, the plugin lets you report suspicious indicators back to Malwarebytes. The Claude marketplace listing gives the purpose of reporting as helping to protect others. Among the six tools that the Malwarebytes plugin provides is one named `reputation-report`, listed alongside lookup tools such as `reputation-check_link` and `reputation-check_phone`.